# Reading one log line: a 403 after a move to Workload Identity Federation

A service in a Claude Platform organization switched last week from an API key to Workload Identity Federation, which authenticates with short-lived tokens instead of keys. Its Messages API calls now fail like this:

```
status:  403
type:    permission_error
message: Your IP address isn't in this organization's allowed range.
```

**What the line means.** The organization uses IP allowlisting, a beta feature. An organization admin or owner keeps a list of IP ranges in settings, and that one list applies across the whole organization. Anthropic compared this request's public IP address with the list, found that it wasn't allowed, and denied the request. A person connecting from the same address would get a page titled "Your current network can't access this organization" instead of an error response.

**Why the new credential made no difference.** The check applies to Workload Identity Federation tokens as well as API keys. On the Claude API, that holds for the Messages, Message Batches, Token counting, Models, Files, and Skills endpoints.

**The fix.** Add the public address that the service's traffic leaves from. An admin or owner can edit the list in settings, and the Admin API lets the organization change it from its own systems.

**Whether to roll back the migration.** Keep it. An allowlist restricts where a key works and puts no limit on how long it works. In a Claude Platform organization, moving to Workload Identity Federation or setting a short key expiration is safer than relying on the allowlist alone.